**"is not available for this session": what now?**

*Got a 400 with `async_tools_unsupported` creating a Claude Managed Agents (beta) session. The message has `is not available for this session`. Meaning?*

This one concerns availability. Anthropic either doesn't offer async tools to you as the caller, doesn't offer them for the configuration that this session uses, or has stopped offering them.

To proceed, create the session without the `async_tools` field (`asyncTools` in Java and PHP, `AsyncTools` in C# and Go), or contact support. The same error code also covers a different message, `does not support async tools`, which names an unsupported model and can be solved by choosing a supported one. For the message you received, the fixes are omitting the field or contacting support.